# Design note: limits and retention for Managed Agents skills

This note covers the constraints on a design in which several agents share one Claude Managed Agents session and each is specialized with skills. Managed Agents skills are in beta.

**What a skill does.** It is a reusable, filesystem-based resource holding workflows, context and best practices for a domain. An agent applies its skills by itself when they fit the task, and this holds for every kind of skill, so the design needs no step that triggers them.

**Capacity.** The ceiling is 500 skills for each session, not for each agent. The platform counts the deduplicated set across all agents in that session. If one agent has `xlsx` and `pdf` and a second has `xlsx` and `docx`, the session holds three skills toward the limit.

**Cost of breadth.** Two things grow with the number of skills. Context window use rises modestly with each one, because the skill contributes instructions and metadata that help the model use it. The time the session's sandbox needs to start also rises as more skills are mounted. Each agent should therefore receive only what its own task requires, rather than a common superset.

**Data retention.** Skills in Managed Agents are not eligible for zero data retention (ZDR). The one exception is self-hosted Managed Agents under Legacy ZDR. A session is a stateful resource, and its transcript remains until you delete it, so the design should say when transcripts get deleted.